`limit`, `page` and `include_archived` control the listing of dreams, the research-preview memory curation jobs in Claude Managed Agents. The list covers all non-archived dreams in the workspace and puts the newest first. `limit` defaults to 20 and has a maximum of 100, and `page` is the pagination cursor. Archived dreams appear only when `include_archived` is set to `true`. A Python loop over the results looks like this:

```python
for listed_dream in client.beta.dreams.list(limit=20):
    print(listed_dream.id, listed_dream.status)
```